**`/v1/vaults/{vault_id}/credentials` in the beta Claude API**

The path `/v1/vaults/{vault_id}/credentials` is the collection endpoint for credentials in the beta Claude API for vaults. It serves two operations, which differ only by HTTP method. A `POST` request creates a credential, and a `GET` request lists credentials. The `{vault_id}` segment identifies the vault, and no credential ID appears in either call.

```
POST /v1/vaults/{vault_id}/credentials
GET /v1/vaults/{vault_id}/credentials
```